**Q: I never set effort. I figured Claude Opus 5.5 and Claude Sonnet 5.5 both start at the same level, or that Opus starts higher. Correct?**

Neither assumption holds. Claude Opus 5.5 defaults to the `medium` effort level, and Claude Sonnet 5.5 defaults to `high`. Effort is one of the Claude Platform settings that trade cost for intelligence, and you can choose it for each request. If you compare these two models with effort left unset, you are comparing Claude Opus 5.5 at `medium` with Claude Sonnet 5.5 at `high`. Record the effort level next to every result, or set it explicitly on both models when you want them at the same level.